When you are iterating quickly in Claude Code and reading every result yourself, long thinking from Claude mostly adds waiting. A rename that touches a few files, a brainstorm, or a rough first sketch comes out much the same without the added deliberation, because your own review directs each step. To get a first version back faster in these cases, lower the effort level, the setting for thinking length, by typing this in the session:

```
/effort low
```